A script that manages a Claude Platform organization or reports on it, through the Admin API or the Compliance API for instance, works with a different key from the one used for Messages. That key is unable to call Claude, so a program that also sends messages needs another credential for that part, such as a Developer API key. The organization-focused key is called the Admin API key.